**Briefing: Questions and Answers on the Guidepoint Plugin for Claude**

*What kind of product is this, and where is it found?*
Guidepoint appears in the Claude marketplace as a plugin. The listing page carries an "Add to Claude" link and sums up the offering in one line: "Real-time access to trusted expert knowledge."

*What is it for?*
The plugin is meant for people doing research and making decisions. Guidepoint presents it as a way to bring trusted expert insights directly into those workflows in real time.

*How many tools does it list?*
One. The Tools part of the marketplace listing contains a single entry, `search_library`. No other tool is named there.

*Who does Guidepoint say stands behind it?*
Guidepoint credits its own staff. By the company's account, the offering is powered by an in-house team whose members are former investment analysts.

*What does Guidepoint claim about quality and scale?*
In its own words, "we combine institutional-grade quality with the volume needed for decision-critical work." The sentence makes two claims together: that the material meets an institutional standard, and that there is enough of it to support work on which decisions depend.

*Whose statements are these?*
The descriptions of the analyst team, the quality and the volume are Guidepoint's, written in the first person on its Claude marketplace listing. Anyone repeating them in a vendor summary should attribute them to Guidepoint.